**Briefing for managers whose teams will work with a new agent**

This briefing summarizes what Anthropic's forward deployed engineering (FDE) playbook for enterprise agents, described in a December 7, 2026 article by Abby Sticha, says about the people around a production agent.

*Human review.* According to the FDE team, most agents in regulated work go live with a person checking some or all of what they produce. That review comes down over time. At launch, an agreement is in place with the business and risk teams on the evidence that justifies reviewing smaller samples.

*Training.* People who will work with the agent need to know four things: what it does, what it does not do, how to escalate, and how to override it. They should also be told that overriding the agent is expected and is not a sign that something has gone wrong.

*Change management.* The playbook holds that training alone will not carry a rollout, since "explaining how the agent works often does not change how people work." Each group of users should get its own explanation of why to use the agent, covering what becomes easier for them, what will be different in their day, and what remains with them.

*Procedures.* The agent and the SOP (standard operating procedure) have to stay in step. Whenever a procedure changes, the agent's instructions should be updated at the same time, so that the agent is not working from old and new guidance side by side. Updates also flow the other way. Each decision that subject matter experts make during the build goes back into the SOP, which leaves the enterprise with sharper procedures for its people as well as for its agent.